Every Friday afternoon, an engineering director named Helen wants to look back over the past seven days. Her teams produce hundreds of messages, task changes and document edits in that time, and a full list would take longer to read than she has.

She can ask for a weekly digest through Anthropic's Enterprise Search plugin. Its digest skill summarizes activity across connected tools, and the `--weekly` flag sets the window to the last 7 days. For weekly digests specifically, the skill instructs Claude to "prioritize significance over completeness — highlight what matters, skip noise."

Helen should therefore expect a selective report, not an exhaustive log of the week. Minor activity may be left out on purpose so that the significant items stand out. The skill attaches this instruction to the weekly case; the default window, `--daily`, covers only the last 24 hours.